A freelance growth consultant has logins for two clients who both use Faraday, the customer context platform. Before asking Claude to change anything, he wants to know which client's setup it will be working in.

The listing for the Faraday connector in the Claude marketplace answers this. It states that every tool operates only within the Faraday account that the user authenticates as, and that the tools work over Faraday's own first-party API. According to that listing, the sign-in sets the boundary: the account he signs in to is the only one the tools act on.

In practice, he checks which client's Faraday account he signs in to when he authorizes the connector, because both the read tools and the write tools are confined to it.